Workspace isolation is a prompt caching rule that applies on three platforms: the Claude API, Claude Platform on AWS, and Microsoft Foundry. There, cached prompt prefixes are separated between workspaces as well as between organizations, and each workspace builds its own cache. The rule does not extend to Claude Models on Google Cloud (Google managed) or Amazon Bedrock, where caches are isolated by organization only.